`/project-artifact` is the command that creates a status page with Anthropic's project-artifact plugin in Claude Code:

```
/project-artifact
```

Simply asking for a status page for the project works as well. The user points the plugin at the project's sources, for example the repo and its pull requests (PRs), a tracker, or a design doc. The plugin then builds the page, publishes it, and tells the user the URL.